The cold-start-interview skill of Anthropic's legal-clinic plugin (claude-for-legal repository) names three settings that clinics most commonly tweak after setup. Practice areas change when the clinic takes on a new one. Supervision style, meaning formal review queue, configurable flags or lighter-touch, changes too, and the skill says many clinics start one way and shift after the first semester. Jurisdiction and local rules change when a matter lands in an unusual court. It adds that when `/ramp` misses something or `/draft` uses the wrong caption format, the fix is usually in the clinic's `CLAUDE.md` configuration file.